Wedding planners paste vendor quotes and guest lists into a planning app, which forwards them to Claude along with a system prompt describing the couple's preferences. The developer wants a small "request size" label beside the send button. He needs to know what to pass in and where the number comes back.

Token counting in the Claude API TypeScript SDK supplies it. `client.messages.countTokens` is called with `model`, `messages` and `system`, and the response carries the count in its `input_tokens` field.

```typescript
const system = "The couple prefers outdoor venues.";

const countResponse = await client.messages.countTokens({
  model: "claude-opus-5-6",
  messages: [{ role: "user", content: pastedQuotes }],
  system: system,
});

console.log(countResponse.input_tokens);
```

He passes the same model, conversation and system prompt that the real request will use, so the label describes what the planner is about to send. The number counts input tokens.